Suppose a client of the Claude API's beta IP Allowlist API reads `ip_ranges_version`, and the organization's IP allowlist changes before the client sends its replacement list. The replacement is not saved, and the client needs to read the list again. Replace IP Allowlist (POST `/v1/organizations/ip_allowlist`) answers such a request with HTTP status 409 and `error_code: "ip_allowlist_version_mismatch"`.